**A user's style guide and an operator's rulebook**

Two trusted files reach a Claude API application. One is a style guide that the user expects Claude to follow, and it may be sent in a user message. The other is a set of instructions that nobody except the operator can change. It gets loaded a single time, and whenever the operator revises it, the newer version is appended after what was already sent. The vehicle for that second file is a `role: "system"` message, on models that accept one.